**What does the Launch Radar template in claude-for-legal actually come with?**

Launch Radar, a Claude Managed Agent template in Anthropic's claude-for-legal GitHub repository, scans a product team's launch tracker (Jira, Linear or Asana) for launches likely to need legal review. It provides four things:

1. A working manifest, meaning the deploy configuration for the agent.
2. A security-tiered pipeline, in which only the `tracker-reader` worker touches untrusted ticket content and only `memo-writer` holds Write.
3. A radar memo that cites every launch back to its tracker URL.
4. A handoff path to the full `launch-review` skill, for launches that need a complete legal review memo instead of a radar entry.

These pieces are a starting point: the template is a cookbook and not a production-ready agent.